A small video studio has four ideas for Claude integrations: its cloud project tracker, the editing app on each workstation, a hardware controller, and a timecode calculator that needs no outside data. Its technician, Ravi, asks where each should run.

The `build-mcp-server` skill in Anthropic's mcp-server-dev plugin gives a likely direction for a Model Context Protocol (MCP) server based on what it connects to. A cloud API (SaaS, REST, GraphQL) points to a remote HTTP server, which fits the tracker. A local process, filesystem or desktop app points to MCPB or local stdio, which covers the editing app; MCPB is a local server packaged with its runtime, and local stdio is a script launched on the user's machine. Hardware, OS-level APIs or user-specific state point to MCPB. Pure logic or computation with nothing external, like the calculator, can go either way and defaults to remote.